**Briefing: the Exporter.dev plugin**

Exporter.dev is a plugin listed in the Claude marketplace. Its listing is on claude.com, at https://claude.com/marketplace/plugins/exporter-dev, and describes the plugin in a single sentence: "Search and read your Linear and Notion, and see what changed."

That sentence names two services and three activities. The services are Linear and Notion, and the word "your" points to the user's own Linear and the user's own Notion. The activities are searching, reading and seeing what changed. A person who uses Exporter.dev can therefore look for something in Linear or Notion, read what is there, and find out what has changed.

Two further details on the listing concern where the plugin comes from and how it is labeled. The maker is credited with the line "Made by system operator", so system operator is the name given for the party that made Exporter.dev. The listing also carries the label "Anthropic verified". These are separate pieces of information: system operator is the maker, and Anthropic is the name in the verification mark.